`You've hit your monthly spend limit` appears in Claude Code on a plan with included usage when a request needed usage credits and those credits have reached a spend limit. A request needs usage credits in two cases. In the first, one of your plan's usage windows has run out. In the second, only usage credits pay for the request, as with a request to a model that bills to usage credits.